**`Text1`, `Field_7` and unnamed PDF fields**

`Text1` and `Field_7` are the examples of machine-style field names given in the command file for `/pdf-viewer:fill-form`, part of Anthropic's PDF Viewer plugin. According to that file, many real-world PDF forms have fields named this way, or fields with no name at all. The label that a person would read, such as "Date of Birth" or "SSN", is printed next to the field on the rendered page and is not stored in the field metadata.